**`maxBudgetUsd` and `max_budget_usd` (Claude Agent SDK)**

`maxBudgetUsd` in TypeScript and `max_budget_usd` in Python are the query options that set a spend limit in the Claude Agent SDK. Neither has a limit by default. The amount measured against the cap is the call's own spend, and that includes requests made by subagents, the separate agent instances Claude spawns for subtasks. This describes TypeScript SDK v0.3.219 and Python SDK v0.2.127 and later, so upgrade from an older release before relying on the cap.

```python
from claude_agent_sdk import ClaudeAgentOptions

options = ClaudeAgentOptions(max_budget_usd=5.0)
```